**Which connection strings need a security edit for 0.20.0?**

Every database connection string that uses a password needs a look before you run self-hosted Claude Managed Agents 0.20.0, apart from the Compose stack's own string. The threat is a host that impersonates your database and captures the password. Where the database and any pooler in front of it support SCRAM authentication, `require_auth=scram-sha-256` closes the gap. The other accepted option, and the one to use without SCRAM support, is `sslmode=verify-full`.